The `known-systems.md` reference of the Claude for Manufacturing plugin defines when a connector may be reported as live. A connector counts as live only when its tools are present in the session and return for the account in use. Being declared in the plugin's `.mcp.json` file does not make it live, and neither does the customer saying that it is set up.